**Where do the predictions in Anthropic's agentic coding report come from, and how firm are they supposed to be?**

The 2026 Agentic Coding Trends Report names eight trends that Anthropic predicted would define agentic coding (software work done by AI agents) in 2026. Anthropic says the trends were inspired by its own experiences working with customers. It is explicit about their limits: the predictions reflect what Anthropic was seeing with customers at the time, "not certainties about tomorrow." Anthropic offers them as a framework for thinking about the year ahead and acknowledges that the future will bring surprises.